`ephemeral` is the only cache type that Claude prompt caching supports, and it is the value given as `type` inside `cache_control`. A cache entry has a lifetime of 5 minutes unless the 1-hour duration is set. This Python call uses a top-level `cache_control` with the default lifetime, though a prompt must also reach the model's minimum length to be cached:

```python
client = anthropic.Anthropic()

response = client.messages.create(
    model="claude-opus-5-6",
    max_tokens=1024,
    cache_control={"type": "ephemeral"},
    messages=[
        {
            "role": "user",
            "content": "Analyze the major themes in 'Pride and Prejudice'.",
        }
    ],
)
```